`managed-agents-2026-04-01` is the `anthropic-beta` value used in Anthropic's example requests for List Session Thread Events, the beta endpoint that returns a Managed Agents thread's events. Those examples pair it with an `anthropic-version` of `2026-10-21`:

```
anthropic-version: 2026-10-21
anthropic-beta: managed-agents-2026-04-01
```

The same pair appears in the example for the Claude API, for Claude Platform on AWS and for Google Cloud (Anthropic managed).